`tear-sheet` is one of the skills in the S&P Global plugin for Claude. It generates professional company tear sheets, and it draws on S&P Capital IQ data obtained via the Kensho LLM-ready API MCP server. The skill's description says to use it whenever a user asks for a tear sheet, a company one-pager or a company profile.